Once a quarter, a used-book marketplace rewrites blurbs for its whole catalogue by looping over synchronous calls to Claude Opus 4.5. Nobody is waiting on any single blurb, yet the job pays full price.

The Batch API bills requests at 50% off. On Claude Opus 4.5 the discount covers both directions: input drops from a base of $5 to $2.50 per million tokens, and output drops from $25 to $12.50 per million tokens.

Suppose a run consumes 40 million input tokens and 8 million output tokens. At base prices that is $200 plus $200, or $400. Submitted through the Message Batches API, the same run costs $200.

The developer should send the catalogue job as batch requests and also check the calendar, since Claude Opus 4.5 is deprecated and retires on January 22, 2027. Claude Opus 5.6 is the recommended replacement.